Someone implementing recommended Claude Code automations needs to know which file each one belongs in. Subagents go in `.claude/agents/[name].md`, hooks go in `.claude/settings.json`, and skills go in `.claude/skills/[name]/SKILL.md`, with `[name]` replaced by the name of the agent or skill. Live documentation lookup through the context7 MCP server is added by running `claude mcp add context7`. These locations and the command appear in the report template of claude-automation-recommender, the skill in the claude-code-setup plugin of anthropics/claude-plugins-official.